Enable group mappings, the option that sets roles from Identity Provider (IdP) groups under JIT or SCIM provisioning in Claude or Claude Console, can strip access from the person configuring it. If that person isn't assigned to an IdP group mapped to an Admin or Owner role, their permissions are downgraded to User. Setup therefore includes placing oneself in a group that will be mapped to Admin (in Console) or Owner (in Claude).